Before letting his team use an automated helper during reporting season, a director of research wants to know the order in which it works and where it checks itself. The earnings command in the equity-research plugin of Anthropic's repository anthropics/financial-services lays out four steps. Step 1, Gather Information, establishes the company and the quarter. Step 2, Verify Timeliness, confirms the data is the latest available and is marked critical. Step 3, Load Earnings Analysis Skill, uses `skill: "earnings-analysis"` to build the report. Step 4, Deliver Output, hands over a DOCX report and a summary. The freshness check therefore sits ahead of any analysis, and the director can tell his team that the command is meant to settle its inputs and data date before writing begins.